An online furniture store wants fresh descriptions for its whole catalog. The developer estimates 40 million input tokens and 10 million output tokens, and she needs a cost figure before the job gets approved.

Claude Sonnet 5.6 (`claude-sonnet-5-6`) charges $2 per million input tokens and $10 per million output tokens. At those base prices the input comes to $80 and the output to $100, for a total of $180.

Her first plan was a loop of ordinary requests. Sending the work through the Batch API is cheaper, because batch requests get a 50% discount that covers both input and output. For Claude Sonnet 5.6 that works out to $1 per million input tokens and $5 per million output tokens, so the same catalog job costs $40 plus $50, or $90.